**Our ZDR paperwork with Anthropic never went through the portal. The new workspace exists now, so am I clear to start using it?**

Check with your Anthropic account team first. A company whose zero data retention (ZDR) terms were signed somewhere other than the Verification Portal should ask them before any traffic goes through a newly created Claude workspace.

This comes up when you create workspaces to separate ZDR-eligible end customers from ineligible ones on the Claude API, Claude Platform on AWS, or Claude Models on Google Cloud (Anthropic managed). Leave your workloads where they are until you've asked. Meanwhile, you can review the new workspace's spend and rate limits, because it doesn't copy settings from your other workspaces.